Three hours into a sprawling chat about single-cell data, Dmitri wonders how much room is left before the conversation gets too long. In the old Claude Science desktop app, which has closed, he would have checked the Context usage feature, and he can't find that label in Claude.

Claude Science in Claude shows this information in a different place. In a long chat, Claude summarizes earlier messages. After that has happened, Dmitri selects **Compacted conversation** to see how full the context window is. The timing matters: this check applies after Claude has summarized earlier messages in a long chat, so that is the point at which he should look for **Compacted conversation**.